**When a 404 on the list and a 403 on a mark are normal**

A 404 error from the request for the newest Enterprise Frontier Safeguards (EFS) eligibility list version, or a 403 error from marking a customer as eligible, doesn't always point to a problem. Before troubleshooting on Claude Platform, consider how your customers obtain EFS. Nothing needs repair if they apply to Anthropic directly, because downloading the list and marking customers aren't available to your platform in that case.